**Troubleshooting: the Claude apps gateway won't boot after a `desktop` block edit**

The Claude apps gateway reads `gateway.yaml` once, at startup. A managed policy in that file can carry a `desktop` block of Claude Desktop settings, and certain contents of that block stop the gateway from booting. Check these causes in turn.

**A bad value on a known key.** If Claude Desktop would reject the value or silently drop it, as with an empty value, boot fails. Fix the value.

**A key the gateway works out itself.** The inference connection, the model list and the OTLP relay can't be written in `desktop`. Configure them through `upstreams`, `models` and the `forward_to` setting under `telemetry`.

**An old name.** A legacy alias of a current key is refused, so write the current name.

**A `selfHosted` prefix.** Starting with Claude Code v2.1.300 on the gateway server, any key whose name begins with `selfHosted` fails, including the keys for a self-hosted session host. Delete them before you move the gateway to v2.1.300 or later.

**A likely typo or an unfamiliar choice.** Writing `disable_auto_updates` for `disableAutoUpdates` fails, and the error suggests a name. A new choice in a known key's fixed list of values fails too. When the name or value really exists in a newer Claude Desktop release, upgrade the gateway to the latest release. Otherwise, correct it or remove it.

**A very old gateway.** Before v2.1.232, only 11 feature-gate keys were accepted, among them `chatTabEnabled` and `disableAutoUpdates`, and every other key was rejected. Before v2.1.227, `chatTabEnabled` and `chatAdvancedFileAnalysisEnabled` were rejected as well.

Testing the policy before you deploy shows whether a name or value will fail.